**Annotated configuration: the issuer and rule behind GitHub Actions access to Claude**

Two JSON objects describe what Anthropic trusts when a GitHub Actions workflow uses Workload Identity Federation (WIF) to obtain a short-lived access token for the Claude API.

*The federation issuer* names where tokens come from:

```json
{
  "name": "github-actions",
  "issuer_url": "https://token.actions.githubusercontent.com",
  "jwks": { "type": "discovery" }
}
```

- `issuer_url` is GitHub's hosted issuer of identity tokens.
- `jwks` is set to discovery mode, which suits GitHub because its OIDC discovery document and JWKS are publicly available. When GitHub rotates keys, Anthropic picks up the new ones without action from you.

*The federation rule* determines which workflow runs are allowed to authenticate. This one trusts runs on a repository's main branch:

```json
{
  "name": "gha-main",
  "issuer_id": "fdis_...",
  "match": {
    "subject_prefix": "repo:your-org/your-repo:ref:refs/heads/main",
    "audience": "https://api.anthropic.com",
    "claims": {
      "repository_owner": "your-org"
    }
  },
  "target": {
    "type": "service_account",
    "service_account_id": "svac_..."
  },
  "workspace_id": "wrkspc_...",
  "oauth_scope": "workspace:developer",
  "token_lifetime_seconds": 600
}
```

- `issuer_id` takes the issuer's `fdis_...` identifier.
- `match` holds the conditions. `subject_prefix` concerns the token's `sub` claim, `audience` is the same value the workflow requests its token with, and `claims` constrains further claims such as `repository_owner` or `ref`.
- `target` points to a service account by its `svac_...` identifier.
- `workspace_id`, `oauth_scope` (`workspace:developer`) and `token_lifetime_seconds` (600) complete the example.

Everything under `match` should admit only the workflow runs that you intend to trust.